**How skills reach a Managed Agents sandbox**

An agent's skills are stored by Anthropic and have to be copied into the sandbox for a Claude Managed Agents (beta) session. In `cloud` environments the download is automatic. On infrastructure you run, a `self_hosted` environment, the skills land in `{workdir}/skills/` through a fetch that requires both a `client` and a `session_id`. The SDK pieces that perform it are `EnvironmentWorker` and `AgentToolContext`.